Setting a target CPA or ROAS, adding negative keywords, managing Customer Match lists and adjusting geo and language targeting are Google Ads tasks that can be done from a Claude chat. So can choosing budgets, bidding strategies, ad schedules and keywords, pausing or enabling, and building Search and Display campaigns, ad groups and responsive search ads. The plugin whose Claude marketplace listing offers these actions is Windsor.ai, which creates new campaigns and ads paused and has Claude request confirmation first.